**Q: Oops, I fired off a message with a typo while Claude was still busy. Can I get it back?**

Yes, provided Claude hasn't read it yet. In a Claude Code cloud session, anything you send while Claude is working waits in a queue until Claude gets to it. Click the ✕ on the queued message and its text goes back into the message box, where you can fix the typo or write something different. The window closes once Claude reads the message: from then on it remains part of the conversation and can't be taken back this way.